**What did Claude Code 1.0.94 bring for todos, memory and Vertex?**

*I'm catching up after a break. Was there ever a way to list Claude's todo items, edit memory files I imported, or use a global endpoint on Vertex?*

All three landed together in Claude Code 1.0.94 on August 27, 2025. The release added the `/todos` command, which listed the current todo items. It expanded the `/memory` command to allow direct editing of all imported memory files. And for Vertex users, it added support for global endpoints. That last item had a condition: global endpoints on Vertex were added for supported models, so the support did not extend to every model.